A backend developer, Hiroshi, is writing the parser for an inventory tool that records which token issuers his Anthropic organization has. His first draft treats the whole response as a plain list and loops over it directly, which does not match what comes back.

The Claude API's List Federation Issuers endpoint, `GET /v1/organizations/federation_issuers`, returns an object with two top-level fields. `data` is an array of `FederationIssuer` objects, and `next_page` is either a string or null. A last page has this outline, with the issuers omitted:

```json
{
  "data": [],
  "next_page": null
}
```

Hiroshi should loop over `data` and give `next_page` a nullable type, because null signals that no more results exist. Calls need an `org:admin` OAuth access token; Admin API keys are not accepted.